**`resized_size`: return value and defaults (Python)**

`resized_size` is Anthropic's reference function for the `(width, height)` that Claude resizes an image to, measured before padding. An image already within the limits comes back with the same dimensions. Both `max_edge` and `max_tokens` default to 1568, the standard resolution tier's limits. Look up the model's tier before calling, and use `max_edge=2576, max_tokens=4784` for high-resolution-tier models.

```python
import math


def count_image_tokens(width: int, height: int) -> int:
    return math.ceil(width / 28) * math.ceil(height / 28)


def resized_size(
    width: int,
    height: int,
    max_edge: int = 1568,
    max_tokens: int = 1568,
) -> tuple[int, int]:
    def fits(w: int, h: int) -> bool:
        return (
            math.ceil(w / 28) * 28 <= max_edge
            and math.ceil(h / 28) * 28 <= max_edge
            and count_image_tokens(w, h) <= max_tokens
        )

    if fits(width, height):
        return (width, height)
    if height > width:
        resized_h, resized_w = resized_size(height, width, max_edge, max_tokens)
        return (resized_w, resized_h)

    aspect_ratio = width / height
    lo, hi = 1, width
    while lo + 1 < hi:
        mid = (lo + hi) // 2
        if fits(mid, max(round(mid / aspect_ratio), 1)):
            lo = mid
        else:
            hi = mid
    return (lo, max(round(lo / aspect_ratio), 1))


print(resized_size(1920, 1080))  # (1456, 819)
```